Adding a second bucket to an AWS account calls for a second CloudFormation stack, or a second folder if you use Terraform. When the new bucket serves another Anthropic organization, which is allowed, the two organizations can't share: each has a bucket and a KMS key to itself. The resources involved are the bucket, the key, and IAM roles, made together by one file or individually with your own tooling. They make up customer-owned storage for Enterprise Frontier Safeguards (beta) on AWS.